**How much warning comes before a new key**

Firmware-update software at a device maker ships on a slow release train. Its developers pinned a signing key in their audit verifier and worry that a change will arrive with no time to prepare.

The verifier checks the Access Transparency transparency log (beta), whose checkpoints are signed statements covering every entry so far. For a planned new key, Anthropic adds a row to the published key fingerprints table in its documentation no later than 30 days ahead of the first checkpoint that key signs.

During a planned rotation, the key also shows up in `log_keys` from `GET /v1/compliance/transparency_log/keys` throughout that period. A key added beside the current one differs: `log_keys` lists it after it starts signing. The table is therefore the place to watch, since it announces every planned key in advance.